**Setup in `/claude-api hillclimb` wants my "harness paths". What counts, and where do they get saved?**

Harness paths are the files that make up the eval machinery for your Claude app. Name three kinds: the runner script, the grader, and any other file that the eval command executes. If the command runs a helper file along the way, that file belongs on the list too.

The workflow records them in the loop's state file, `_state.json`, under `harness_paths`. Each path is written relative to the repository root, not as an absolute path on your machine. The runner uses this list for change detection: it refuses to start when a listed file has changed since you last ran it with `--approve-harness`.